`stop_reason: "schema_enforcement_failed"` appears on a Claude Sonnet 5.6 response in the rare case that the output doesn't match the schema you supplied. It applies to two features, structured outputs and strict tool use. None of the models that you might migrate from returns this value: Claude Sonnet 5.5, Sonnet 5, Sonnet 4.6, Sonnet 4.5, Sonnet 4, Haiku 5.5 and Haiku 4.5 all lack it, so existing code needs a new branch. Amazon Bedrock handles the mismatch differently and sends back an error in place of the stop reason.